Claude Science, Anthropic's local application for macOS and Linux, runs an OS-level sandbox underneath the human-approval broker that gates its agent's actions. The sandbox has allowlist-proxy network egress, defenses against server-side request forgery (SSRF) and DNS rebinding, and seccomp hardening. Plan mode is also on by default, which means the agent drafts a step-by-step plan and waits for approval before executing.